`CLAUDE_CODE_RETRY_WATCHDOG_USAGE_LIMIT_RECHECK_MS` was added in Claude Code 2.1.305. It works together with unattended retry mode, which Claude Code identifies by `CLAUDE_CODE_RETRY_WATCHDOG`. Its purpose is to let that mode notice when a usage limit has been lifted before the limit's reset, according to the release's changelog entry.